**Q: I'm new to the tool runner in Anthropic's TypeScript SDK. What can I pass to it? Is it the same as a normal message request?**

Almost. `toolRunner(params)`, called as `anthropic.beta.messages.toolRunner()`, returns a `BetaToolRunner`, the beta object that runs your tools over a conversation. It accepts all standard message parameters except `compaction`, plus three more:

- `tools: Array<BetaToolUnion | BetaRunnableTool>` is the array of tools.
- `max_iterations?: number` caps tool execution iterations, with no limit by default.
- `thread?: false` sends the whole history with every request, instead of using the default message thread.

```ts
const runner = anthropic.beta.messages.toolRunner({
  model: 'claude-sonnet-5-6',
  max_tokens: 1000,
  messages: [{ role: 'user', content: 'What is the weather in San Francisco, CA?' }],
  tools: [weatherTool],
});
```

Here `weatherTool` is a runnable tool that you defined. `compaction` is excluded because every request in the loop would compact again. With the `compact-2026-09-04` beta, call `runner.compactBeforeNextTurn()` instead.